**Q: Same settings.json has a top-level `effortLevel` and a per-model one. Which does Claude Code use?**

The per-model one wins for that model. Within a single settings file, a model's `effortLevel` inside `modelSettings` (the key that saves effort per model) takes precedence over the top-level `effortLevel`:

```json
{
  "effortLevel": "medium",
  "modelSettings": {
    "claude-opus-5-5": {
      "effortLevel": "high"
    }
  }
}
```

Here this file gives Opus 5.5 `high`, not `medium`. That rule holds within one file only. Across several files, Claude Code first picks the highest-precedence file that sets an effort level for the model, so an `effortLevel` in managed settings outranks a level saved in your user settings.